**Sorting skills by a usage metric**

Skill usage rows arrive sorted by `skill_name` unless the request picks one of four metrics: `invocation_count`, `distinct_user_count`, `estimated_overage_spend` or `attributed_list_price`. On the Claude API's `GET /v1/organizations/analytics/skills`, for Claude Enterprise organizations with a `read:analytics` key, that choice goes in `order_by`; values other than these five get a 400. Custom sorting does not mix with breakdowns: when `group_by[]` or a `product`, `rbac_group_id` or `user_id` filter is present, including `order_by`, or `order` on its own, fails with 400.

```http
GET /v1/organizations/analytics/skills?date=2026-03-02&order_by=distinct_user_count
```